Accountants who want to work on QuickBooks client books from Claude but lack the matching Intuit account do not have to pay to open one. The connector's marketplace listing puts it this way: "If you don’t have an Intuit Accountant Suite account, you can create one for free." That statement comes from the listing for the Intuit Accountant Suite connector, which serves accounting and bookkeeping firms.